Network quality in Zoom's Meeting SDK Web Client View is graded on a 0-to-5 scale, on which 3 through 5 count as good, 2 as normal, and 0 or 1 as bad. That `level` arrives with a `userId` and `type: 'uplink'` through `onNetworkQualityChange`. The Zoom plugin's Client View skill groups three more events with it: active speakers come as `[{userId, userName}]` from `onActiveSpeaker`, audio QoS from `onAudioQos` and video QoS from `onVideoQos`.

```javascript
ZoomMtg.inMeetingServiceListener('onActiveSpeaker', (data) => {
  // [{userId, userName}]
  console.log('Active speaker:', data);
});

ZoomMtg.inMeetingServiceListener('onAudioQos', (data) => {
  console.log('Audio QoS:', data);
});
```